Choosing an agent to leave running overnight, Kyle Joshi wanted one number: how often did planted instructions manage to take it over while its automatic safety check was on? The Trajectory Labs evaluation, commissioned by Anthropic and run on the versions of Claude Code and Codex publicly available as of July 17, 2026, gives that comparison. It ran 72 indirect prompt injection scenarios 10 times each. None of the 720 attempts succeeded against Claude Fable 5, Opus 5, or Sonnet 5 running Claude Code's auto mode, in which a classifier screens each tool call. Against GPT-5.6 Sol running in Codex v0.144.5's Auto-review permission mode, 5.83% of attacks succeeded. Anthropic notes that first-party browser extension safeguards were not part of the test.